**Self-reported origin data in Inference hooks requests**

Some information in an Inference hooks request (Claude Enterprise only) can come from the app's own description of itself, which Anthropic does not check. A label such as `claude-code` or `"desktop"` can help your AI security server route a request, yet it proves nothing about where the request originated. A security-critical allow or deny verdict needs more support than such a label. The two fields to treat as routing hints, outside any trust boundary, are `source.client` and `source.application`.